`starting_at` and `ending_at` can span up to 31 days in a Usage and Cost Analytics API request grouped by project, project tag or both (beta, Claude Enterprise). The 31-day limit stays the same when the request has a project or project tag filter, when `time_bucket_width` is `1d` for daily rows, and when the parameters go to the usage endpoint for token usage. Shorter time buckets and other dimensions fall under separate limits on grouping by project or project tag.